Async tools in Claude Managed Agents loosen a restriction on sessions that are waiting on the client (`stop_reason: requires_action`). Ordinarily such a session accepts only settle events, those that resolve in-progress work: `user.tool_confirmation`, `user.tool_result`, `user.custom_tool_result` and `user.interrupt`. With async tools, the waiting session usually accepts a `user.message` as well, though not in every case.